An agency that builds museum-shop storefronts belongs to several Anthropic organizations. Its developer registered a Google Cloud bucket by API yesterday and now starts hand-writing Terraform to create it.

That work is unnecessary. Customer-owned storage in Enterprise Frontier Safeguards (beta), which keeps Sealed Safety Data in your own bucket, supplies the Terraform file through the Claude Console, including for buckets registered with the Admin API.

Open the **Data retention** page and select **Organization** at the top. With several organizations to choose from, confirm that you're in the one that registered the bucket. Click **Finish setup** beside that bucket, select **Terraform**, and enter your Google Cloud project's ID. Download `customer-bucket-setup-gcs.tf` into an empty folder. The setup commands run from that folder, and the dialog shows the two `terraform` commands with your own values.